**When `auto` blocks something, does the session crash? And what does the agent get told?**

The session keeps running. In Claude Managed Agents (beta), `auto` is the permission policy under which the server evaluates each tool call before it runs. If the server evaluates a call as high-risk, it denies the call and hands the agent an error tool result. That result has `is_error` set to `true` (`isError` in Java and PHP, `IsError` in C# and Go), and its content follows this template:

```
Permission to use {tool_name} has been denied.
```

Unlike a call that pauses for approval, a denied call isn't waiting on you. Your client cannot override the denial, so there is no approval step to build for this outcome.